At a train station's lost-and-found desk, travelers describe missing items in a web form. The developer wrapped the Claude request in two retry loops: one for replies with no function call, another for arguments that fail validation.

Two Messages API settings together replace both loops. `tool_choice` type `any` (forced tool use) makes Claude call one of the tools. `strict: true` on each tool definition (strict tool use) makes the inputs match the schema. In the Python SDK:

```python
client = anthropic.Anthropic()

response = client.messages.create(
    model="claude-opus-5",
    max_tokens=1024,
    tools=[{
        "name": "report_lost_item",
        "description": "Record an item that a traveler lost at the station",
        "strict": True,
        "input_schema": {
            "type": "object",
            "properties": {"item": {"type": "string"}},
            "required": ["item"],
        },
    }],
    tool_choice={"type": "any"},
    messages=[{"role": "user", "content": "I left a green umbrella on platform 4."}],
)
```

The pairing needs a model that accepts forcing, such as Claude Opus 5. On Claude Fable 5.2 and 5.1, Mythos 5.2 and 5.1, Opus 5.6 and 5.5, and Sonnet 5.6 and 5.5, `any` returns a 400 error.